# Comparing the identifiers in Claude Tag source levels

In the Anthropic Terraform provider (public beta), the `anthropic_beta_claude_tag_slack_workspaces` data source gives each Claude Tag Slack workspace a `sources` object, which names the settings level that each value in `settings` comes from. Four of the levels under `items.sources.model` and `items.sources.reply_mode` hold identifiers, and they differ in attribute name and prefix. Every attribute below is a read-only string.

| Source level | Attribute | What it identifies | Starts with |
|---|---|---|---|
| `slack_workspace` | `slack_workspace_id` | the workspace | `slws_` |
| `slack_channel` | `slack_channel_id` | the channel | `slch_` |
| `slack_parent_channel` | `slack_channel_id` | the parent channel | `slch_` |
| `slack_grid_channel` | `slack.channel_id` | the channel, in Slack's own terms | `C` or `G` |
| `slack_grid_channel` | `slack.workspace_id` | the workspace the channel is in | `T` |

The two `slch_` levels are easy to confuse, because `slack_channel` and `slack_parent_channel` both name their attribute `slack_channel_id` and share the prefix. The enclosing level tells you whether the identifier belongs to the channel or to its parent.

The `slack_grid_channel` level is shaped differently. It wraps its values in a nested `slack` object that holds Slack's own identifiers for the channel under that other workspace. A `channel_id` there looks like `C0456EFGH`, and a `workspace_id` looks like `T0123ABCD`.

For `slack_workspace`, the single `slws_` string is also what `items.sources.instructions` holds at that level, so the workspace level reads identically for `instructions`, `model` and `reply_mode`.